# Reading the messages about Claude Design projects that didn't move

A project moving from standalone Claude Design into Claude, where it becomes an artifact, usually moves whole. When something blocks it, the wording on screen indicates the next step. Templates follow the same steps as projects.

**"Can move without some files"** appears in the results of moving several projects at once. The projects listed there stayed in the standalone version while the others moved. To keep their files, open each project in the standalone version and fix them first, which requires a paid plan. To go without them, check the selection and click "Move without those files"; the omitted files can't be moved later.

**"Review 3 projects,"** or a similar count, is the button on a notice about unmoved projects. It leads back to them after the results are closed, and it appears both on the Artifacts page in Claude and on the standalone home page.

**"This project can't move yet"** is a banner at the top of a project that stays blocked even without its problem files. Click "See what's in the way," fix what it lists, and click "Check again."

**File reasons** each have a matching repair, and downloading the project beforehand preserves anything you delete. Files "too large for an artifact" get shrunk or removed. Those "with a name an artifact can't use" need a new name. "A kind an artifact can't hold" calls for converting or removing. A file that "can't be opened" should be saved again or removed, and one "with characters that can't be read" fixed or removed. Removal is the only answer for "Can't go in an artifact."

Anything that still can't move should be downloaded before the standalone version closes on December 14, 2026.